**`external_key_validation_timed_out`**

`external_key_validation_timed_out` is an error code that the Claude API's External Keys endpoints return with HTTP status 400. Its meaning is that Anthropic's validation of the External Key did not finish in time, so the request was refused. The caller should wait a moment and then send the request again.

```
error_code: "external_key_validation_timed_out"
```